# Request errors and command-line errors in Claude Code

An error in Claude Code is easier to fix once you know where it started. Two of the origins are the Claude API, which Claude Code calls for model responses, and the command line.

## An error from the API

This message is a request error:

```text
API Error: Output blocked by content filtering policy
```

Its text comes from the API. It means that the API's output content filter stopped the response Claude was generating. Recovery happens inside the conversation: rephrase your last message, or approach the task differently. You can also step back to a checkpoint before the turn that triggered the block by pressing Esc twice or running `/rewind`.

## Errors from the command line

Command-line errors have four origins:

- the `claude` command line and its subcommands
- a command name that you submit at the prompt
- commands such as `/security-review`, which gather context by running shell commands before their prompt runs
- `/tui`, which relaunches the CLI

The category is therefore wider than what you type in a shell. A slash command entered in a running session can produce one too.

A typical member is the conflict between `--bg` and `-p` (or `--print`):

```bash
claude --bg -p "<task>"
```

These flags ask for incompatible things. `--bg` starts a background session, meaning one that you attach to later with `claude agents`. `--print` runs non-interactively and never starts the interactive session that `claude agents` attaches to. The resulting job would be unattachable, so the two cannot share one invocation. Rewording the prompt doesn't help here, because the remedy is to remove one of the flags.